# Permission modes in Claude Code Desktop

Claude Code Desktop is the **Code** tab of the Claude desktop app, a graphical way to use Claude Code with a Pro, Max, Ultra, Team, or Enterprise subscription. Every session there runs under a permission mode, the setting that determines how much Claude may do before it needs your approval. You can check the current mode in the row under the prompt box.

Four modes cover different balances of speed and oversight.

**Manual** gives you the tightest control. Claude asks before it edits a file and before it runs a command. Each proposed change appears as a diff with buttons to approve or decline it.

**Accept edits** removes the approval step for file edits. Claude auto-accepts those edits, which makes iteration faster, and an indicator such as `+12 -1` appears so that you can review what changed.

**Auto** hands the checking to a classifier. The classifier works in the background, reviews Claude's actions, and blocks the risky ones instead of putting a question to you.

**Plan** changes the order of work. Claude first proposes an approach and only afterward starts on the task. This is useful ahead of a large refactor, where you want to see the approach before the work begins.

One way to keep the four apart is to ask who checks what. In Manual mode you approve edits and commands. In Accept edits mode file edits go through without your approval. In Auto mode a classifier screens the actions. In Plan mode you see the proposal before any work starts.